A checklist at a car-sharing startup lists the fields for a new nightly fleet-review agent: name, agent, environment, opening message, timetable. A colleague points out that one setting for new jobs is missing.

That setting is `async_tools`. On a Claude Managed Agents scheduled deployment, which creates a session each time its cron schedule fires, the value `{type: "enabled"}` gives every run's session async tools, and it should be set on new deployments. In a raw JSON body it reads:

```json
"async_tools": {"type": "enabled"}
```

In the Python SDK, the same value is passed to `client.beta.deployments.create` as `async_tools={"type": "enabled"}`.

One caution comes with it: async tools change how a client answers calls, so any client code at the startup that answers the session's calls has to account for them. Deployments require the `managed-agents-2026-04-01` beta header, which the SDK adds automatically to that call.